# The two API events in Cowork's OpenTelemetry export

Cowork, on Team and Enterprise plans, can export events to an OpenTelemetry (OTel) collector once an admin configures an OTLP endpoint. For sessions that run on a user's computer, this needs Claude desktop app version 1.1.4173 or later. Two of the exported events describe traffic between Cowork and Claude.

**`api_request`** is logged for each API request to Claude. On top of the standard attributes that events carry, such as `session.id`, it records when the request happened (`event.timestamp`, in ISO 8601 format) and a counter for ordering events that share a timestamp (`event.sequence`). It names the `model`, for example `claude-sonnet-5`, and reports `duration_ms` in milliseconds and `speed`, which is `"fast"` or `"normal"`. The `cost_usd` attribute is an estimated cost in US dollars; the billing dashboard holds the official figures.

Four attributes on `api_request` count tokens. `input_tokens` and `output_tokens` give the number of input and output tokens, `cache_read_tokens` counts tokens read from cache, and `cache_creation_tokens` counts tokens used for cache creation.

**`api_error`** is logged when an API request to Claude fails. It shares `event.timestamp`, `event.sequence`, `model`, `duration_ms` and `speed` with the request event, and adds three attributes that describe the failure. `error` holds the error message, `attempt` gives the attempt number for retried requests, and `status_code` holds the HTTP status code.

The status code arrives as a string, not a number. When the failure is not an HTTP error, the value is the string `"undefined"`, so a parser that converts every `status_code` to an integer fails on those events.